**Q: The file is missing from storage when Claude makes the second call. Can I send a fresh upload URL, and put the old one in the error for debugging?**

No to both. With the experimental MCP file extension (`io.modelcontextprotocol/files`), your server must not answer the second call of an upload with another upload request, the `input_required` result that lists upload targets. If the file didn't arrive, return a result with `isError: true` and don't run the tool.

Treat the upload URL and `requestState`, the string that matches the second call to the first, as secrets. Keep both out of results and errors.